**How to stop a dream and tidy up after it (Python SDK)**

Dreams, a research preview feature of Claude Managed Agents on the Claude API, are asynchronous jobs that build a new memory store from an existing store and past session transcripts. These steps stop one that was started by mistake. In the code, `client` is a Python SDK client and `dream` is the object returned at creation. The SDK sends the required `dreaming-2026-04-21` beta header.

**1. Cancel the dream.**

```python
client.beta.dreams.cancel(dream.id)
```

A `pending` or `running` dream becomes `canceled` at once. Repeating the call is safe, since canceling a dream that is already `canceled` is an idempotent no-op. A dream that has already finished as `completed` or `failed` cannot be canceled, and the call returns 400.

**2. Wait before recording token counts.** In-flight work needs a moment to wind down, so the `usage` fields might keep changing for a few seconds after cancellation. If you need the final count, call `client.beta.dreams.retrieve(dream.id)` repeatedly until `usage` stops changing.

**3. Deal with the partial output.** The output memory store remains, holding whatever the pipeline produced before it stopped. Inspect it if that is useful, and remove it through the Memory Stores API if it is not. The inputs need no repair, because a dream never modifies or deletes them.

**4. Archive the dream.**

```python
client.beta.dreams.archive(dream.id)
```

This call fills in `archived_at`, and `status` stays `canceled`. The order of the steps matters: only `completed`, `failed` or `canceled` dreams can be archived, and trying it on a `pending` or `running` dream returns 400. Archiving the same dream a second time is another idempotent no-op.